**So I can just ask Claude in plain English to type check a file once Pyright LSP is installed?**

Correct. With the Pyright LSP plugin installed in Claude Code, an ordinary request is enough to draw on its type checking. The plugin's Claude marketplace listing offers two example prompts:

- "check this file for type errors"
- "what type issues are in my Python code"

These are given as examples of the kind of thing you can ask. Behind the request is Pyright, Microsoft's static type checker for Python, running as a language server that activates automatically when you open Python files. The listing says Claude uses Pyright's diagnostics to identify type errors.